**How to switch a PHP service from `bedrock-runtime` to `bedrock-mantle`**

Amazon Bedrock offers Claude through two integrations, and the Anthropic PHP SDK has a class for each. Moving a service between them changes the class name and also the way the object is created.

**1. Find the current client.** Code that targets `bedrock-runtime`, the `InvokeModel` API, uses `Anthropic\Bedrock\Client`. Search for its static constructors, the class methods that return a ready client. This class has two of them, `::fromEnvironment()` and `::withCredentials()`, and the service may call either one.

**2. Check that a match really is Bedrock.** The same method names appear on clients for other clouds. `Anthropic\Vertex\Client` is created with `::fromEnvironment()`, and `Anthropic\Foundry\Client` with `::withCredentials()`. In a codebase that spans several platforms, read the namespace before editing a line.

**3. Replace the construction.** The `bedrock-mantle` client is `Anthropic\Bedrock\MantleClient`. It is instantiated with `new`, and the region goes in the named argument `awsRegion`:

```php
use Anthropic\Bedrock\MantleClient;

// $region holds the AWS region for this deployment
$client = new MantleClient(awsRegion: $region);
```

Renaming the class while keeping the old static call does not follow the SDK's usage for this client.

**4. Leave `Anthropic\Aws\Client` out of this change.** Its name suggests a general AWS client, but it belongs to Claude Platform on AWS, an integration distinct from Amazon Bedrock. That client is in beta, sits outside the `Anthropic\Bedrock` namespace, and requires `aws/aws-sdk-php` as a soft dependency (an extra package installed beside the SDK).

Each Bedrock integration has its own platform setup guide with code examples, one for `bedrock-mantle` and one for `bedrock-runtime`.